**Am I right that the initiating-coverage skill holds off on writing Page 1 until the analysis is finished?**

Yes. In the report assembly workflow (Task 5) of the initiating-coverage skill, part of the equity-research plugin in Anthropic's financial-services repository, Page 1 is the Investment Summary. Claude writes it in Phase F, only after all the analysis is complete, and its bullets synthesize the entire report. By then the financial analysis, valuation and appendices are already in the document. One phase follows: in Phase G, Claude auto-generates the table of contents and adds page numbers to all pages.